`mcp_egress_blocked_error` in the Sentry autofix quickstart for Claude Managed Agents means this setting is missing from `environment.yaml`:

```yaml
allow_mcp_servers: true
```

Restoring it and re-running `./agents/setup.sh` clears the error. A separate symptom is a session that never calls a Sentry tool or parks waiting for a confirmation. There the tools were disabled or set to `always_ask` in the Console after an agent update, and the five tools need to go back to enabled and always allow.